**Design note: sizing a long-running Managed Agents multiagent session**

Three structural limits shape a multiagent design in Claude Managed Agents (beta). Two terms matter here. The *roster* is the set of agents a coordinator may spawn. A *child thread* is the context-isolated event stream in which one spawned subagent runs.

| Limit | Value |
|---|---|
| Roster entries | 20 at most, with no more than one `self` |
| Delegation depth | One level |
| Child threads per session | 25 at most, counting idle ones |

**Roster size and thread count are separate.** One rostered agent may be spawned many times. A roster with two entries can thus reach the 25-thread ceiling, so plan around the number of spawns as well as the number of roles.

**Idle threads still occupy a slot.** A subagent that has delivered its report and gone idle continues to count. When a long session needs more than 25 threads over its life, archive the finished ones.

**Hierarchies are flat.** A design with a director, team leads and workers does not map onto the roster, because a roster member must not carry its own `multiagent` configuration. List the workers directly under the coordinator.

**High item counts point to workflows.** When the job is to review hundreds of documents, cross-check many sources or repeat a single step across many items, use a dynamic workflow run.

**Concurrency guidance belongs in the prompt.** The coordinator's `system` prompt is the place to state how many subagents to run at once. It should also say what to hand off and to whom, which work the coordinator retains, and which jobs fall below the threshold for delegation.